**Why output-patterns.md recommends examples**

The `output-patterns.md` reference of the skill-creator skill, in Anthropic's anthropics/financial-services repository, gives a reason for its Examples Pattern, the practice of putting input/output pairs in a skill. It states: "Examples help Claude understand the desired style and level of detail more clearly than descriptions alone." The statement follows a commit-message sample in which two input/output pairs come before a one-line description of the style.